**Which Claude streaming format is more complex**

Code that reads a stream able to hold several content blocks of different types must cope with more structure than a simpler stream presents. Of the two Claude streaming formats compared in a reference answer from the July 2, 2024 Claude Cookbook guide "Retrieval augmented generation", the one with this multi-block shape is the Messages API. Text Completions streaming was described there as the less complex of the pair for that reason.